A new hire on an internal tools team is asked to explain at the next standup what happens between an employee typing a message to a Zoom assistant and the assistant acting on it.

The architecture in the Zoom plugin's AI-powered Team Chat bot use case (in Anthropic's knowledge-work-plugins repository) gives him a sequence to describe. The employee's message arrives at the Team Chat bot as a webhook. The bot then calls the LLM, which is Claude or GPT, and parses the LLM's response for intent, meaning what the user wants done. From there the flow splits three ways. The bot can create a meeting through the Zoom REST API, get user info through the REST API, or send a response in Team Chat. The parsed intent is what decides which of the three branches runs.